Twice now, Grace has moved a contractor to a different level of access by hand on the **Users** page of Claude for Government, and twice he has ended up back where he was. Her tenant has directory provisioning (SCIM) connected.

While provisioning is connected, it is the source of truth. A seat tier, which determines Claude models and usage limits, or a role, which controls admin portal access, that an owner sets manually on the Users page can be overwritten at the next reconciliation, the pass that applies directory pushes to the user list. Setting someone to **Unassigned** by hand can be overwritten as well.

For a permanent change, Grace should change the contractor's group membership in the directory or adjust the organization's mappings on the **Group mappings** page.